**Troubleshooting: no session ID to resume after a failed Claude Agent SDK query (TypeScript)**

**Symptom.** A worker runs a single-shot `query()` with an S3 session store, which mirrors the transcript to a bucket. The query throws, and the follow-up call has nothing to pass as `resume`.

**Cause.** The session ID arrives on the result message as `message.session_id`. A single-shot `query()` yields an error result and then throws (in Python it raises), so code without try/catch can exit before using the ID.

**Fix.** Record the ID inside the loop and catch the exception around it.

```typescript
import { query } from "@anthropic-ai/claude-agent-sdk";
import { S3Client } from "@aws-sdk/client-s3";
import { S3SessionStore } from "./S3SessionStore"; // copied from examples/session-stores/s3

const bucket = process.env.TRANSCRIPT_BUCKET;
if (!bucket) throw new Error("Set TRANSCRIPT_BUCKET");

const store = new S3SessionStore({
  bucket,
  prefix: "transcripts",
  client: new S3Client({ region: "us-east-1" }),
});

let sessionId: string | undefined;
try {
  for await (const message of query({
    prompt: "List the TypeScript files under src/",
    options: { sessionStore: store },
  })) {
    if (message.type === "result") sessionId = message.session_id;
  }
} catch (error) {
  console.error(`Session ended with an error: ${error}`);
}
```

Here `bucket` must name an S3 bucket that your AWS account owns. Python captures the ID with `if isinstance(message, ResultMessage): session_id = message.session_id` inside try/except.

**If the ID is still undefined.** Connection failures and process failures produce no result message, so the loop never sees an ID. After an error result, by contrast, the ID is already captured when the exception arrives.

**Resuming.** Pass the store together with the ID: `options: { sessionStore: store, resume: sessionId }`, or `ClaudeAgentOptions(session_store=store, resume=session_id)` in Python. The SDK reads the transcript from the store rather than the local filesystem, and the agent regains the earlier context. The later call may run on a different host, provided its working directory matches the original run's.